On Monday morning, two data analysts compare screens. Both use Claude Code and neither has installed or upgraded anything lately, yet Mei has a capability that Anthropic just enabled and Jonas, back from a week's leave, doesn't.

Installs and upgrades aren't the only triggers for this gap. Claude Code enables certain features through feature flags fetched from Anthropic, and when Anthropic turns one of those features on, it can be missing in a person's first session after the change. Jonas is in that first session, while Mei has already started Claude Code several times since.

Once Claude Code fetches the flags in Jonas's current session, it saves them on his machine, and he has the feature the next time he starts Claude Code there. This relies on the fetch happening, which Claude Code skips in some cases, such as a Claude apps gateway session.